**What a gateway owner attaches**

Adaeze maintains the front door to her university's internal research services. Claude's requests to it keep getting turned away, and she wonders whether to send Anthropic everything her server captured.

Her service is connected as a gateway through **Federated agent access** in Claude Tag, one of four connection types alongside an AWS role, a Google Cloud identity, and an authorization server. When no troubleshooting entry resolves a gateway problem, the evidence to send your Anthropic account team is the line from your gateway's log.

Adaeze picks out that line for the failing request and makes sure it holds no token, because a token itself is never sent. She adds her organization name, the channel, the time with its time zone, and the error text Claude reported, including the HTTP status.